Stopping one agent in a Claude Managed Agents (beta) multiagent session requires naming its thread. If no thread is named, the interrupt reaches all threads that aren't archived, including the primary one. In Python, put the thread's ID in `session_thread_id` on a `user.interrupt` event and send it through `client.beta.sessions.events.send`:

```python
client.beta.sessions.events.send(
    session.id,
    events=[{"type": "user.interrupt", "session_thread_id": thread.id}],
)
```